This Compliance API message arrives as a 400 with type `invalid_request_error`:

```text
Compliance API is not enabled for this organization
```

The key is valid, but the API is not enabled for the organization or parent organization that the key belongs to. Every endpoint returns it until the API is enabled, and again if an administrator turns the API off. One exception covers certain endpoints for a linked Claude Console organization with Enterprise Frontier Safeguards. Enable the Compliance API, then resend.